The cloud team has finished its part and sent Emeka, a backend developer, a long resource name and an email address. He now has to make the repository's security scan run against Google Cloud.

For the Claude Security Plugin's GitHub Action, he creates two variables: `GCP_WORKLOAD_IDENTITY_PROVIDER`, the provider's full resource name, and `GCP_SERVICE_ACCOUNT`, the service account's email address. He adds `id-token: write` to `permissions`, then these steps:

```yaml
      - uses: google-github-actions/auth@v2
        if: github.event.pull_request.head.repo.full_name == github.repository || !github.event.pull_request
        with:
          workload_identity_provider: ${{ vars.GCP_WORKLOAD_IDENTITY_PROVIDER }}
          service_account: ${{ vars.GCP_SERVICE_ACCOUNT }}

      - id: claude-security
        uses: anthropics/claude-plugins-official/plugins/claude-security
        with:
          use_vertex: "true"
          vertex_project_id: your-project-id
          vertex_region: global
          default_sonnet_model: claude-sonnet-5
          default_opus_model: claude-opus-4-8
```

The `if:` condition skips the sign-in for external branches, such as forks, since steps placed before the action would otherwise run for them too. Emeka replaces `your-project-id` with his project and keeps the action's other inputs.